Halfway through a long data-migration job, Oluwaseun, a platform administrator, changes which stronger model his agent turns to for hard decisions. An hour later he checks the running job and sees that consultations still go to the old model. He suspects his change was not saved.

The old model is expected there. In Claude Managed Agents (beta header `managed-agents-2026-04-01`), the stronger model is the advisor, set by a `{"type": "advisor", "model": ...}` entry in the agent's `multiagent.agents` roster. A session's advisor is fixed when the session is created. Changing it on the agent affects sessions created afterward and leaves a running session unchanged. To use the new advisor, Oluwaseun creates a new session. He can confirm which model answered by retrieving an advisor thread, whose `agent.type` is `"advisor"`, and reading `agent.model`.